The `cma-with-repositories` wrapper clones one session's repositories on a self-hosted Claude Managed Agents server, and it does so before the worker starts. A worker launched without it still runs the session, but with no repository, and the client gets no error. Put the wrapper in front of the worker's command:

```bash
cma-with-egress cma-with-repositories ant beta:worker run ...
```

An image that runs the release archive's `kubernetes/sandbox/worker.sh` needs no such change, because that script starts the worker this way.